`/catalog-setup` is one of the slash commands in the DataHub Skills plugin, which is listed in the Claude marketplace as a DataHub development and interaction toolkit. The command covers four pieces of setup work: it sets up the DataHub connection, installs the CLI (command-line interface), configures authentication, and configures default scopes.